Does your terminal scroll back to the top in the middle of Claude's work, or flash while tool output arrives? In the Claude Code CLI, the mode that targets both symptoms is fullscreen rendering, available as a research preview. People working in iTerm2, inside tmux, or in the VS Code integrated terminal tend to see the biggest improvement, since in terminals like these the limiting factor is how fast they can render what they receive.